Only office addresses are on the approved list of a surveying-equipment dealer's Claude organization, and its data-center firewall denies whatever isn't listed. An engineer is about to deploy the software that links an internal calibration server to claude.ai from that data center.

A Claude Enterprise MCP tunnel needs two separate changes here, one on the network and one in the organization.

On the network, the firewall must allow DNS and outbound connections on TCP 443 to the required hostnames.

In the Claude organization, the IP allowlist must include the egress address of the deployment, or that of its forward proxy if traffic leaves through one. An Owner adds this entry, so the engineer looks up the address and passes it along. An organization without an IP allowlist needs only the firewall change.